The rubric reference for the hiring-screener skill, in Anthropic's Small Business plugin, requires every criterion to be checkable against a resume, since vague criteria get scored on impressions. It rejects "Strong communicator" as unmeasurable from a resume and says that in practice it becomes a proxy for writing polish, which is itself a proxy for schooling. Its preferred wording is "Has worked directly with commercial customers on site — scheduling, explaining work, handling complaints," which gives the screener something to look for and quote.